Preview events on a Claude Managed Agents (beta) stream are never persisted, but the session they belong to is stateful: its transcript remains until it is deleted. Streaming with event deltas therefore falls under the same data handling as the rest of Managed Agents, which covers `/v1/agents`, `/v1/sessions`, and `/v1/environments`. Apart from self-hosted Managed Agents under Legacy ZDR, that status is "not eligible" for zero data retention (ZDR).